Text wrapped in `<think>...</think>` tags has no use in a saved conversation summary, so the Claude Cookbook's Python instant compaction recipe drops it before storing session memory. The cleanup applies twice: once to the first summary created in the background and again to every updated version. Each call keeps the cleaned string from the Anthropic SDK response and discards the second return value, which holds the stripped blocks. The regex-based helper responsible is `remove_thinking_blocks`.

```python
summary, _ = remove_thinking_blocks(response.content[0].text)          # on creation
updated_summary, _ = remove_thinking_blocks(response.content[0].text)  # on update
```